**Q: We put in a temporary workaround and things are stable now. I figured Claude's oncall handoff would count that as done and leave it off the to-do list. Correct?**

That isn't how the template treats it. In the report template for the `oncall-handoff` skill of Anthropic's claude-tag-oncall plugin, a workaround that is holding the system together counts as an open item, so it appears in the Open items list. The entry has to say what removes the workaround and when. Like any other open item, it takes one line with an imperative next step, the responsible person or team as plain text, and a link to the Slack thread where it was handled.